**Short glossary for upload latency in Claude API conversations**

**Time to first token (TTFT).** The wait between sending a request and receiving the first piece of output. Measured at the client, it includes uploading the request.

**Prompt caching.** A cache read lets the model skip reprocessing a prefix that it has already seen. The client still uploads the entire conversation on every call.

**Message thread.** A Claude API feature, set through the `thread` field, that lets each call after a conversation's first send only its new messages. The model goes on reading the whole conversation, and the thread itself caches nothing. Prompt caching therefore stays in use beside a thread, and any test of threaded against unthreaded requests runs with caching on in both versions.

**Append-only history.** A conversation in which earlier content is never edited, only extended. A thread needs this shape. Code that rebuilds history for each request gains nothing from one.

**Gap.** The time between two calls, with tool execution and the user's pauses counted. For a thread to fit, every gap has to be shorter than a thread lasts.

**Good candidate.** A workload that meets three conditions at once: many calls over one growing, append-only history, gaps short enough for the thread, and something heavy to leave out of the upload. A long accumulated prompt, large payloads and a slow uplink each count as heavy.

**First call.** The opening request of a conversation, which has nothing earlier to omit. A thread lowers client-side TTFT only on the calls that follow it, so a one-call task is unaffected, and so is any wait that is measured on a task's first call.

**"Can't tell."** The result to expect when a thread is timed on short prompts.